**Q: I've been using Claude Cowork heavily and my tasks are piling up into one big jumble. Some are for a product launch, others for hiring. How do I sort them out?**

Use projects. Claude Cowork lets you organize your tasks with projects, and that is the feature meant for the jumble you describe. In your case, the launch tasks could go under one project and the hiring tasks under another. Cowork is for collaborating with Claude on shared workspaces and long-running tasks, and projects are its way of keeping those tasks in order as they accumulate.